# Questions and Answers: Adopting Progressive Discovery in an MCP Client

Progressive discovery is a pattern for Model Context Protocol (MCP) hosts in which the model finds tools through a `search_tools` meta-tool and full definitions enter its context only as needed.

**My host has just a few tools. Do I need this?**
Not if their definitions occupy only a small part of the context window. Loading all of them is fine in that case. The time to switch comes when definitions take up a significant part of the window that is available.

**How large can the savings be?**
In one illustrative comparison, a host that loads every tool upfront uses roughly 150,000 tokens for definitions alone. Discovering tools on demand, and loading only what the task calls for, takes roughly 2,000 tokens.

**Must I write the search myself?**
Not always. Certain model providers, Anthropic and OpenAI among them, have tool search built in, and you may prefer that over custom code when it is available. Check your own provider's documentation for an equivalent. A custom implementation makes sense in two situations: the provider lacks the feature, or you need specialized retrieval logic, for instance domain-specific ranking or access-control filtering.

**For a custom search, is keyword matching enough?**
Keyword matching with BM25 or regex is simple and effective, especially when tools have descriptive names and descriptions, as `salesforce_updateRecord` does.

**When would embeddings be the better pick?**
Embedding-based search retrieves tools by vector similarity over their descriptions. It copes better with synonyms and semantic matches, so consider it when queries tend to use different words than the tool descriptions do.